# Glossary for parsing Compliance API chat responses

These terms appear when a Claude Enterprise organization reads claude.ai chats through the Compliance API.

**List chats.** The endpoint `GET https://api.anthropic.com/v1/compliance/apps/chats`. Its entries hold metadata only, for example `id`, `name`, `href`, `model`, `organization_uuid`, `project_id`, `user`, `tags` and the timestamps `created_at`, `updated_at` and `deleted_at`.

**Get chat messages.** The follow-up endpoint that supplies message content, attached files and inline artifacts. It takes one chat ID per call:

```bash
curl --fail-with-body -sS \
  "https://api.anthropic.com/v1/compliance/apps/chats/claude_chat_01H5CWunD7RpVJ5bHa8RCkja/messages" \
  -H "x-api-key: $ANTHROPIC_COMPLIANCE_ACCESS_KEY" \
  -H "anthropic-version: 2026-10-21"
```

**Artifact.** A structured document that Claude generates inside a chat.

**Unified Claude experience chat.** Both endpoints return it the same way as any other chat. If the chat continues in a session in the cloud, it still comes back as one chat. Some documented exceptions cover material that chat messages do not return.

**`tool_use` block.** An entry in a message's `content` that records work Claude did in that cloud session, giving the tool's `name` and `input`.

**`tool_result` block.** The entry holding the tool's output. Its `tool_use_id` matches it to the call that produced it. The block can also hold connector text kept in a file.

**`deleted_at`.** A field that is populated once a user has deleted the chat in claude.ai. The chat stays in the list with an empty `name`, and its messages are returned with no content. The message content, attached files, tool-generated files and artifacts are deleted with the chat, except for documented cases of content that remains after a delete. An exporter should handle such an entry as a deleted chat, not as an updated one.